Organic adoption of practices that worked was the outcome DoorDash hoped for as it looked to extend its AI experiments beyond a few teams with executive sponsors. The ideal route was to take written artifacts from each success example and pass them to various leaders. Scaling remained an open question at the time: "We're still trying to figure out how to scale that," co-founder Andy Fang told Boris Cherny in their Office Hours interview.